**Don't search Claude API error strings in Rust**

Looking for a phrase like "rate limit" inside an error message is the wrong way to classify failures from the Claude API Rust SDK. The message can be logged, but decisions should rest on typed values. There are two levels: the variant of the returned error, and, for API errors, the category that `kind()` reports. The types behind them are `CallError` and `ApiErrorKind`.

```rust
use anthropic::{ApiErrorKind, CallError};
// Err(CallError::Api(error)) if error.kind() == ApiErrorKind::RateLimit => ...
```